A roommate chore-splitting app has a Python prototype and a Java production backend. Both describe "who does which chore" as a map from name to task. The prototype runs without complaint, the Java build raises an error, and the team suspects a Java bug.

Both behaviors are expected with structured outputs on Claude Platform, where every key of an object must be listed. A map, dictionary, or record type lists none, and the SDKs react differently. The Java and Ruby SDKs raise an error. The Python and TypeScript SDKs send the `dict` or `z.record()` field as an object with empty `properties`; the API accepts that, but Claude can only return `{}` for it.

So the prototype wasn't getting assignments either. Since roommate names aren't known ahead of time, both codebases should model the field as an array whose items each hold a `key` and a `value`.